The beta `compact-2026-09-04` adds on-demand compaction to the Claude API. It matters on models with preserved thinking (Claude Fable 5.1 and Opus 5.5+ among them), where rewriting earlier turns invalidates later `thinking` blocks. Two patterns become append-only under the beta. One is keep-tail compaction. The other is background compaction, in which a second request writes the summary while the session continues and the summary is then swapped in. Without the beta, both are Tier 3 recurring breaks with no append-only client-side form.